A lab technician plans a long analysis session for tomorrow and doesn't want it interrupted by a request for database credentials. She already holds a key for a site that one of her Claude Science plugins uses and wants it in place today.

Claude Science lets her save that API key ahead of time:

1. Go to **Settings > Capabilities**, and select **Manage** next to **Credentials**.
2. Select **Add key** next to the site.
3. Paste the key, and select **Save key**.

If she is on a Team or Enterprise plan, an Owner first turns on **API keys for plugins** in **Organization settings > Capabilities** and allows the site there if it's waiting. The saved key reaches code that runs in the cloud in her own unshared chats. Code on her own compute or in the new version of projects (beta) doesn't get it.